Several separate review reports can leave a team lead unsure what blocks a merge and what can wait. Deborah, who approves changes for a hotel booking site, needs that sorted out before she decides.

The `/pr-review-toolkit:review-pr` command in the PR Review Toolkit plugin handles this in its aggregation step. After the specialized review agents complete, the command tells Claude to summarize their results in four groups:

- **Critical Issues** must be fixed before merge.
- **Important Issues** should be fixed.
- **Suggestions** are nice to have.
- **Positive Observations** record what's good.

Deborah can read the Critical Issues group first, because those are the items marked as required before merging. The next two groups carry decreasing urgency, and the last one shows what her developers did well.